**New tool fields in 0.3.292: `ListAgents`, SendMessage, `ReadNotifications`**

`ListAgents`, SendMessage and `ReadNotifications` each gained fields in version 0.3.292 of the TypeScript Claude Agent SDK. The `tool_use_result` of `ListAgents` received typed `sections` and `notes`. SendMessage `tool_use` inputs on assistant messages received `recipient_kind`, and their top-level `approve` became always a boolean. The `ReadNotifications` output received two optional fields: `read_at`, when the tool read the session's queued notifications, and `arrived_at` on each notification, when it reached the session.